**What the operator needs to hear from the authorization server's side**

Does any service on the authorization server's ports or the MCP server's ports, such as an admin API, trust the network of the self-hosted Claude Managed Agents deployment? The operator gets the answer from the authorization server's administrator, along with scope names, the token endpoint, the issuer URL written exactly, and a client ID if there is one. This handoff is step 7, the final step of trusting the deployment for workload authorization grants.